`otlpAttrMaxChars` arrived in Claude Desktop v2.31226.0 (2026-10-08) as a configuration key for third-party deployments. It set the length at which Cowork tasks and Code sessions cut captured content in the OpenTelemetry export. A raw API body is one example of such content. The key accepted values from 256 to 15,000,000 characters, and when it was unset the length was 61,440 characters.